The `retrieve` commands for Claude Managed Agents memory stores fetch one item at a time. `ant beta:memory-stores:memories retrieve` returns a single memory entry, and `ant beta:memory-stores:memory-versions retrieve` returns a single version from the edit history. According to the "Agents that remember" workshop, retrieve defaults to `--view full`, so the `content` field is populated. `$MEM` is the store's ID.

```bash
ant beta:memory-stores:memories retrieve \
  --memory-store-id "$MEM" --memory-id <mem_...>

ant beta:memory-stores:memory-versions retrieve \
  --memory-store-id "$MEM" --memory-version-id <memver_...>
```